After a model upgrade, an aquarium-supply chatbot compares four filters across price, flow rate and tank size in unbroken paragraphs. Shoppers struggle to scan the answer. The system prompt still holds a line from long ago: "Avoid markdown and keep lists out of replies."

Rules like that were written for earlier models, which overused bullets and bold in chat. Claude Fable 5.1 leans the other way. It uses bold less and is less likely to reach for headers, lists, or quotation marks.

When replies have less structure than the content needs, the prompt is the place to look. The developer can delete the anti-formatting line, or replace it with a rule that says when specific formatting is appropriate, such as:

```text
Use lists and bullet points when asked to, or when the content is multifaceted enough that they help with clarity.
```